**Which figure wins when references disagree**

When an audited 10-K or annual report disagrees with another reference, the audited filing takes priority. Management commentary from earnings calls and investor presentations ranks second, ahead of sell-side analyst estimates, which help in sizing private companies. Fourth place goes to industry reports (McKinsey and Gartner are the examples) on market sizing and trends. News sits last: it serves for recent developments only and has to be checked against primary sources. This five-level ranking is a standard of Anthropic's `competitive-analysis` skill for competitive landscape decks in the anthropics/financial-services repository.